Samir, a DevOps engineer, has Claude Code hunt for an old hostname across his deployment folders while a script rotates symbolic links in the background. Two searches are refused, each with different wording.

The first says `a path one of its Read deny rules is written through changed while the search was being prepared. Retry.` A `Read` deny rule is a permission rule that blocks reading a path. One of Samir's rules names a path passing through a symlink, and that link changed while Claude Code prepared the search, so a retry is what the message requests.

The second says `it could not be opened (EACCES) — it is unreadable, or is being replaced concurrently.` Here the search root exists but couldn't be opened, and the code in parentheses is the operating system's error.

Neither search ran, and Claude received each refusal as its tool result. These refusals don't appear before v2.1.251.